**The 30-day sandbox state window**

Sandbox state in Claude Managed Agents (beta) is preserved for only 30 days, counted from when the sandbox is created. Activity in the session does not extend the window. Once the 30 days pass, files, installed tools, and the rest of the sandbox state are unrecoverable, and a resumed session starts from a fresh sandbox. If a workflow depends on what the sandbox contains, have the agent write important artifacts to outputs before the window ends.